**Settings.Filters in the Zoom Mail API**

Settings.Filters is one of the ten tags in the Zoom Mail API reference bundled with the rest-api skill of the Zoom plugin, a partner-built Claude plugin in the GitHub repository anthropics/knowledge-work-plugins. The tag groups four operations on a mailbox's email filters: list, create, get and delete. All four sit under one path, and the reference lists no operation for updating a filter.

```
GET    /emails/mailboxes/{email}/settings/filters
POST   /emails/mailboxes/{email}/settings/filters
GET    /emails/mailboxes/{email}/settings/filters/{filterId}
DELETE /emails/mailboxes/{email}/settings/filters/{filterId}
```